A project coordinator at a construction firm leaves a two-hour site planning call unsure what was decided and who agreed to do what. She wants a tool that handles this without her replaying the conversation.

Otter is an AI Meeting Assistant built for this kind of work. According to Anthropic's Claude Platform case study on the company, Otter combines Claude with its own proprietary AI models. The combination provides tools that do three things automatically: summarize discussions, identify action items, and extract meaningful insights from meetings. For the coordinator, the summary covers what was discussed and the action items cover what needs doing next. Otter does not rely on Claude alone, since Claude works alongside the models that Otter developed itself.